A dog groomer opens her morning summary, sees five replies with proposed appointment times, and wonders whether they already went out while she slept.

They have not. In the speed-to-lead skill of Anthropic's Small Business plugin, that summary is the digest of a scheduled run, and replies listed under "drafted, waiting for your approval" are still drafts. The digest tells the owner how to release them:

```
Say "send the qualified ones" or "send all" to approve this batch.
```

In the skill's worked example with five drafts, "send the qualified ones" sends the first three, while "send all" covers the whole batch, including a clarifying question and a referral.

The wording is also controlled. Nothing in the digest is described as answered or booked until the owner has approved it, so a waiting draft is listed as one that "proposes" a time.